**Someone told me Google Cloud gets a shorter model list than the Claude API for progress updates. True?**

That's mistaken. Progress updates, Claude's short notes between tool calls, have one shared list across the Claude API, Claude Models on Google Cloud (both Anthropic managed and Google managed), and Microsoft Foundry (hosted on Anthropic). Nine models are in beta on each:

- Claude Fable 5.2, Fable 5.1 and Fable 5
- Claude Mythos 5.2 and Mythos 5.1
- Claude Opus 5.6 and Opus 5.5
- Claude Sonnet 5.6 and Sonnet 5.5

Use the Messages API, set `thinking.display` to `"updates"`, and send the beta `thinking-display-updates-2026-08-18`.